**My teammate says an agent can show you the workflow it generated. How, and can I ask while it's still running?**

Your teammate is right, but wait before asking. In Claude Managed Agents (beta), a workflow is the program an agent writes to run many agents and combine their results. Let the run end and the session reach `idle` first. Then send a `user.message` that requests a verbatim copy and tells the agent not to launch a new run:

```text
Print the workflow that you started the run with, word for word, in one code block. Do not start another run.
```

Keep both instructions: the first asks for the exact program, and the second rules out a fresh run.